A logistics firm's engineer, Tomasz, has two kinds of instructions to deal with. One batch was written for a different company's AI model, and another was typed by hand by colleagues in the dispatch office. He wants both to work well with Claude without rewriting every line himself.

The prompt improver in the Anthropic Console, announced on October 14, 2024, fits both cases. A developer supplies an existing prompt, and Claude automatically refines it using advanced prompt engineering techniques. Anthropic describes the tool as ideal for adapting prompts that were originally written for other AI models and for optimizing hand-written prompts. Tomasz can take each old prompt to the improver, read the generated version, and then give Claude feedback about what is and isn't working so the prompt is improved further.